**`fallbacks` on a thread: a model can be passed over silently**

`fallbacks` doesn't guarantee that every fallback model is tried on a Claude API message thread (beta). When the API can't rebuild the thread's conversation for one of them, it moves past that model and raises no error. It might skip Claude Opus 5.5 on a Claude Opus 5.6 thread, for instance, or Claude Sonnet 5.5 on a Claude Sonnet 5.6 thread. Should the requested model refuse with no fallback model remaining, the refusal is what you receive. Sending the full conversation without a thread lets you fall back to the skipped model.